The Tavily plugin for Claude Code has a requirement and a setup step. It requires a Tavily API key, which comes from tavily.com. After the plugin is installed, the user authenticates with the Tavily CLI, the command-line tool that powers the plugin's search, extraction, crawling and research skills. Authenticating is the step that gets the user started with the plugin.